**Is attribution automatic, or do I switch it on?**

*New to the Claude API. Before I build with `search_result` blocks on `claude-opus-5-6`: do answers come back linked to my documents out of the box, or do I have to prompt for that?*

Neither. Citations start disabled on `search_result` blocks, and you turn them on with a field on each block:

```json
"citations": { "enabled": true }
```

Once `citations.enabled` is `true`, `claude-opus-5-6` attaches citation references to the response text blocks that draw on that result, with no special prompting. Search results are available on every model.

Three cautions apply. Every search result in the request needs the same setting, or you get an error. A prompt asking for only JSON might yield few or no citations. In Managed Agents, the field must be `true`, yet `agent.message` events still carry no citations.